**Q: I've got a proposal from one supplier and a renewal coming up with another. Any advice on what to hand over so the `/vendor-review` skill from Anthropic's Operations plugin has more to work with?**

Two of the skill's tips fit your situation. For the new supplier, upload the proposal itself: the `/vendor-review` skill says that pricing, terms and SLAs (service level agreements) can be extracted from vendor documents. For the renewal, include your current spend, because knowing what you pay now helps evaluate price changes.

The skill belongs to the Operations plugin in the anthropics/knowledge-work-plugins repository on GitHub, and it is invoked as `/vendor-review` followed by a vendor name or proposal.